**Printing only the text from a Claude stream in PHP**

*Q: Got a stream from `createStream`. How do I echo just the words?*

Filter the events with two `instanceof` checks. In the Claude PHP SDK, an incremental piece of content (a delta) arrives in a `RawContentBlockDeltaEvent`, and a delta carrying text is a `TextDelta`. Both classes live in `Anthropic\Messages`. When both checks pass, the new text is in `$event->delta->text`:

```php
use Anthropic\Messages\RawContentBlockDeltaEvent;
use Anthropic\Messages\TextDelta;

$stream = $client->messages->createStream(
    model: 'claude-opus-5-6',
    maxTokens: 64000,
    messages: [['role' => 'user', 'content' => 'Write a haiku']],
);

foreach ($stream as $event) {
    if ($event instanceof RawContentBlockDeltaEvent && $event->delta instanceof TextDelta) {
        echo $event->delta->text;
    }
}
```

The first check tests the event and the second tests the delta inside it. The named parameters in this call require SDK v0.5.0 or later.